Priya builds a tutoring app in React Native and wants students to join Zoom lessons from inside it. Her first question is which package to add to the project.

The partner-built Zoom plugin, in the GitHub repository anthropics/knowledge-work-plugins, answers this in the React Native setup guide of its Meeting SDK skill. The guide's first step installs the Zoom Meeting SDK React Native wrapper from npm:

```bash
npm install @zoom/meetingsdk-react-native
```

The package `@zoom/meetingsdk-react-native` is a wrapper, so installing it is only the start. The same guide goes on to cover the documented support limits, version alignment with the native iOS and Android Meeting SDKs, provider initialization and platform prerequisites. Priya runs the npm command first and then works through those remaining steps.